**The `limit` parameter of List organizations**

`limit` is an optional numeric query parameter of `GET /v1/compliance/organizations`, the Compliance API endpoint in the Claude API that lists organizations under the parent organization. It sets the maximum number of results in a response. The default is 1000, the minimum is 1 and the maximum is 1000, which means the default is already the largest allowed value. This request asks for at most 50 organizations:

```
GET /v1/compliance/organizations?limit=50
```